**Q: Does the tunnel itself show up as one connector in claude.ai that exposes everything behind it?**

No. With a Claude Enterprise MCP tunnel, every MCP server gets its own custom connector. Build each URL from three parts: the route name from your config, the tunnel domain shown on the tunnel's page, and the server's path.

With a route named `docs`, the domain `abc123.tunnel.anthropic.com` and the path `/mcp`, the result is:

```
https://docs.abc123.tunnel.anthropic.com/mcp
```

A second server on a `search` route would need a second connector with `search` in place of `docs` and its own path. If you deploy another install of an existing tunnel, skip any server that already has a connector.